# Timeline of a Research Only Run

This sequence follows the Research Only workflow of the clinical-trial-protocol skill in the anthropics/healthcare GitHub repository. The workflow executes Steps 0 and 1 and no others, then produces a research summary. Each step is a subskill, meaning a markdown file of instructions kept in the `references/` directory.

1. **Metadata check.** Claude looks for `waypoints/intervention_metadata.json`. If the file exists, Claude loads it and skips any step recorded as finished, showing "✓ Step [X] already complete". Without the file, the run begins at Step 0.

2. **Step 0, intervention details.** Only when the step is ready to execute does Claude read `references/00-initialize-intervention.md`. It then carries out every instruction in that file to collect information about the device or drug.

3. **Step 1, research.** Claude loads `references/01-research-protocols.md` in the same on-demand way for clinical research and FDA guidance. FDA database access is built in for regulatory pathway research. The step draws on the 510(k), PMA, De Novo, Drugs@FDA, Orange Book and Purple Book databases, reaching them by direct FDA database URLs and not by generic web searches.

4. **If either step fails.** The skill's instructions are to ask the user whether to retry or exit, and to save the current state so that the workflow can be resumed.

5. **Summary inputs.** Once Step 1 has completed successfully, Claude reads two saved files: `waypoints/intervention_metadata.json` for the intervention details and `waypoints/01_clinical_research_summary.json` for the research findings.

6. **Summary output.** Claude combines them into a formatted markdown summary and writes it to `waypoints/research_summary.md`.